**Need a full `server.json` for the MCP Registry that offers both a hosted endpoint and an npm install. How is it laid out?**

Use two top-level arrays: `remotes` for the remote endpoint and `packages` for non-remote installation.

```json
{
  "$schema": "https://static.modelcontextprotocol.io/schemas/2025-12-11/server.schema.json",
  "name": "io.github.username/email-integration-mcp",
  "title": "Email Integration",
  "description": "Send emails and manage email accounts",
  "version": "1.0.0",
  "remotes": [
    {
      "type": "streamable-http",
      "url": "https://email.example.com/mcp"
    }
  ],
  "packages": [
    {
      "registryType": "npm",
      "identifier": "@example/email-integration-mcp",
      "version": "1.0.0",
      "transport": {
        "type": "stdio"
      }
    }
  ]
}
```

Neither array is nested inside the other; both sit alongside `name`, `title`, `description` and `version`. With both present, MCP host applications can choose their preferred installation method. The remote URL must be publicly accessible, and the Registry is currently in preview.